A help desk analyst gets two tickets the afternoon her company disabled an experimental Claude Code option. One engineer says it still works in his open terminal. Another restarted and now can't reopen yesterday's migration session.

Both reports match how the block on Code Mode behaves. Code Mode is the feature in which Claude writes JavaScript that makes several tool calls in one step, and an organization blocks it by setting `CLAUDE_CODE_EXPERIMENTAL_CODE_MODE` to `0` in managed settings. Users already in a Code Mode session stay in it until they exit or restart Claude Code, which explains the first ticket. After that they start without Code Mode, and they can't resume their Code Mode sessions while the `0` is in place, which explains the second. A Code Mode session can be resumed only with Code Mode on.